**Deleting sensitive text everywhere it was repeated**

One edit is not enough when a secret or personal data has to leave a Claude API conversation and other places echo it. Each message and summary containing the text needs the same removal. Editing history can invalidate thinking on preserved thinking models such as Claude Sonnet 5.6, but the edit is still right, because privacy and safety come first; later `thinking` and `redacted_thinking` blocks must also go. If the text sits in an API-written summary, discard it whole and write your own replacement. That API-written summary is the compaction block.